A production planner asked vendors to price several order sizes. One vendor skipped the largest size and priced a smaller one by the batch, and the planner needs a fair picture of what was actually offered.

In the claude-for-manufacturing plugin's supplier-bid contract, the supplier bid record has a `breaks` list with one entry per quantity break the request package asked for, including breaks the supplier did not price. The skipped size still has an entry.

Each entry's `unit_price` is null when the supplier quoted a lot, a range or nothing. The `as_quoted` field keeps the supplier's words verbatim, such as "$240 per lot of up to 100 pcs". The fields `lead_time_first_article` and `lead_time_production` hold lead times as stated, with their unit and named start event, as in "5 working days from receipt of parts".